The `<examples>` block in the Claude Cookbook's synthetic test data meta-prompt carries test cases supplied by the user, and it appears only when such examples exist. The meta-prompt, which asks Claude to write a new test case for a prompt template, treats them as samples from a distribution and requests a new member of it. The Python notebook's instruction reads:

```
The goal is to acquire a sense of the statistical distribution the examples are being drawn from. The example you write should be drawn from that same distribution, but sufficiently different from the examples that it provides additional signal.
```